**Q: How do I fetch one specific version of a memory from a Bedrock memory store using the Anthropic Go SDK? I tried passing the version's ID to `Memories.Get`.**

`Memories.Get` expects a memory ID. Versions have their own beta service in anthropic-sdk-go, so call `client.Beta.Bedrock.MemoryStores.MemoryVersions.Get` with a context, the `memoryVersionID` string and an `anthropic.BetaBedrockMemoryStoreMemoryVersionGetParams` value.

```go
// params is an anthropic.BetaBedrockMemoryStoreMemoryVersionGetParams
version, err := client.Beta.Bedrock.MemoryStores.MemoryVersions.Get(ctx, memoryVersionID, params)
if err != nil {
	return err
}
```

The call maps to `GET /v1/memory_stores/{memory_store_id}/memory_versions/{memory_version_id}` and returns `(*anthropic.BetaManagedAgentsBedrockMemoryVersion, error)`. In that URL, `memory_versions` sits directly under the store, and no memory ID appears in the path.